# Worked Example: Counting Real Inquiries in a Gmail Inbox

Suppose a business owner asks Claude, running Anthropic's Small Business plugin, how many inquiries arrived over the past two weeks. The plugin's Gmail inbox traps guide reports on one real inbox that shows how such a count can go astray.

**The raw number.** That inbox received 201 inbound threads in fourteen days. The guide forbids presenting a raw thread count as inquiry volume, so 201 cannot be the answer.

**First filter.** Layer one of the machine mail comes from storefronts and payment processors: order placed, payment received, payout sent, refund issued. Dropping the obvious storefront sender alone is not enough.

**Second filter.** Everything that remained was still noise. Layer two consisted of SaaS onboarding drips, product newsletters, ad-credit promotions, sign-in notifications and one-time password mail. The guide has skills remove bulk and transactional senders such as these:

```
no-reply   noreply   notifications@   store+   learn@   ads-
```

**The result.** Human correspondence in that window was zero. When nothing survives both filters, the skill reports zero plainly.

**Where the inquiries were.** All of the real ones sat under the `Leads` label instead of loose in the inbox. Reaching them depends on the form of the query. The guide has skills confirm the label and its message count with `list_labels`, then search by display name, as in `label:Leads`, with quotes for multi-word names such as `label:"Client work"`. In the guide's side-by-side test on one inbox at one moment, the display name returned 201 threads and the ID form, `label:Label_2`, returned 0, while `list_labels` counted 219 messages under the label.